**Q: I've never written anything for this little Cardputer and I'd love a template. Which of the existing apps should I copy from when I start my own?**

Start from `buddy/device/apps/hello_cardputer.py` in your local `build-with-claude` clone. That is the recommendation of the cardputer-buddy skill, which belongs to Anthropic's cwc-makers plugin and covers work on the Cardputer-Adv's MicroPython app bundle after the device is provisioned.

The skill picks this file over the bundle's other two apps, `claude_buddy.py` and `snake.py`, and calls it the "smallest example of keyboard polling, font, and exit conventions." A new app goes into the same `buddy/device/apps/` directory. Once pushed to the device, it shows up in the launcher menu on the next boot.